A product manager has just installed a web-scraping plugin in Claude Code and is ready to pull a competitor's pricing page. He wonders whether there is a step between installing it and using it, since the plugin belongs to an outside service with its own account.

For the Firecrawl plugin, there is one. After installing it, he runs this command in Claude Code:

```
/mcp
```

That signs him in to Firecrawl in his browser. Firecrawl's marketplace listing gives this sign-in as the first thing to do after installation, ahead of the plugin's commands. Once it is done, he can move on to `/firecrawl:scrape` to extract the pricing page as clean markdown, or to any of the other commands: `/firecrawl:crawl`, `/firecrawl:search`, `/firecrawl:map` and `/firecrawl:agent`.